A team switches its Claude API chat app to show something during the model's thinking, and the screen now lights up sooner. The answer itself may nevertheless arrive later, since display settings can have that effect. To see the full picture, the team records three numbers: when anything first becomes visible, when the first answer text appears, and when the response finishes. The first of them is the headline measure for streaming and thinking-display changes, and the usual quality eval still has to be run.